Suppose a Claude Enterprise member has asked for a higher spend limit and the organization agrees. Two things need to happen: the new cap must be saved as the member's per-user override, and the pending request must be resolved. Setting the cap with `POST /v1/organizations/spend_limits` accomplishes only the first. The Spend Limits API does both at once through the approve endpoint, where `{id}` is the ID of the increase request:

```
POST /v1/organizations/spend_limit_increase_requests/{id}/approve
```